An analyst sizing the market for church software needs to know how one founder measures the opportunity. Specifically, he wants to learn how much preaching happens each week and how many people hear it, in that founder's view.

Michael Whittle, Founder and CEO of Pulpit AI, gave his numbers in Anthropic's case study of the company: "We're excited to continue our partnership with Anthropic to help pastors connect with their congregations. With 5 million sermons delivered worldwide to 2 billion Christians every week, the impact is enormous!"

Sermons are the input to Pulpit AI, which uses Claude to turn each uploaded one into 20+ pieces of content, so Whittle cites the weekly worldwide total as the scale of impact. The analyst should record both figures as Whittle's statement.